**Branching a conversation: where does the branch's instruction go, and can I copy thinking into a fresh thread?**

On Claude models with preserved thinking, such as Claude Fable 5.2, a fork keeps the shared history as it was and adds its own instruction afterward. Place that instruction in the branch's first new user message, or in a `role: "system"` message following that user message.

Copying the thinking blocks elsewhere won't work. A thinking block holds Claude's reasoning and depends on the content that came before it, so it can't be moved to a conversation whose history differs. When you need a new conversation with a different history, begin it from a summary of the old one.